**I'm preparing brokered sign-in for the local Microsoft 365 connector in Claude Desktop on 3P. Our app registration lists `msauth.com.anthropic.claudefordesktop.helper://auth`, and I assumed it has to stay. Does it?**

Remove it. Claude Desktop does not use that URI.

Brokered sign-in, which goes through the OS identity broker on Windows and macOS, has two prerequisites. Each device must meet the broker's device requirements, and the Microsoft Entra app registered for local mode must have the broker redirect URI for every operating system that you deploy to. A fleet with both Windows and macOS devices therefore needs the URI for each. You add them under **Authentication**, in the **Mobile and desktop applications** section. Entra may then display the `msauth` URI under a separate **iOS / macOS** section, which is expected.